`ManagedAgentsEnabled` is an update object in the Claude Compliance API, with the `type` `"managed_agents_enabled"`. It records that the managed agents setting was changed for an organization. `GET /v1/compliance/activities` returns it within the `updates` array of a `ClaudeOrganizationSettingsUpdated` activity. The object's `current_value` and `previous_value` fields are optional, and each contains a boolean or null.

```json
{
  "type": "managed_agents_enabled",
  "current_value": true,
  "previous_value": false
}
```